A front-end developer for a tutoring company shows Message Batches in a table and needs to grey out the "load more" button at the end of the list. His current trick is to count the rows and guess that a short page is the final one.

The Claude API gives a direct answer. The response of the List Message Batches endpoint (`GET /v1/messages/batches`, beta API reference) includes `has_more`, a boolean that indicates whether there are more results in the requested page direction.

The direction matters. After a request with the `after_id` cursor, which fetches the page after a given object, `has_more` refers to results further on. After a request with `before_id`, which fetches the page before an object, it refers to results further back. He disables the button for that direction when `has_more` is `false`.